A freelance programmer is writing the first step of a Zoom login for a client's event-booking site. He wants to know what the server should create and remember before it sends the visitor off to Zoom.

The combined state + PKCE example in the partner-built Zoom plugin for Claude (knowledge-work-plugins repository) answers this in its `/auth` route. It generates `state`, the random value used for CSRF (Cross-Site Request Forgery) protection, with `crypto.randomBytes(16).toString('hex')` and stores it in `req.session.oauthState`. It also generates a PKCE pair, which protects against authorization code interception: a `code_verifier` and a `code_challenge`. The verifier goes into `req.session.pkceVerifier`. Both stored values are needed later, when the callback checks `state` and exchanges the code.

```javascript
const state = crypto.randomBytes(16).toString('hex');
req.session.oauthState = state;

const { code_verifier, code_challenge } = generatePKCE();
req.session.pkceVerifier = code_verifier;
```